# Code review: a helper that loads a reports plugin mid-session

The change under review uses the TypeScript Agent SDK. `q` is the running query, and the application sets `pathToClaudeCodeExecutable` to a separately installed `claude` binary.

```typescript
const result = await q.reloadPlugins({
  addPlugins: [{ type: "local", path: "./plugins/reports" }],
  holdOnCacheImpact: true
});
console.log("reports plugin loaded");
```

**The approach is right.** `addPlugins` is the way to load a folder that wasn't in the `plugins` option at startup. It accepts `SdkPluginConfig` entries, and Claude Code loads them in the same pass that reloads the existing plugins. It needs Agent SDK v0.3.301 or later and Claude Code v2.1.301 or later.

**Blocking: the path is relative.** This call rejects with `add_plugins must be a list of { type: "local", path } entries with absolute paths`. Had the list held more folders, this one entry would have sunk them all. Use an absolute path such as `/opt/my-app/plugins/reports`.

**Blocking: `held` is never read.** `holdOnCacheImpact` holds a reload that would invalidate the prompt cache. When the result has `held: true`, the folder wasn't added and the log line is false. To add it regardless, repeat the call with the same `addPlugins` list and without `holdOnCacheImpact`.

**Blocking: the executable's version is assumed.** A Claude Code executable older than v2.1.301 ignores `addPlugins` and reloads only the plugins the session already had. The call resolves, yet the folder never appears in `result.plugins`. Read `claude_code_version` on the init message, run v2.1.301 or later, and look for the path in `result.plugins` before logging success.